**Q: Which tool prices the option in the LSEG vol command, and what comes back?**

The pricing tool is `option_value`. In step four of its workflow, the `/analyze-option-vol` command from the LSEG Financial Analytics Plugin calls it with three inputs: the underlying, the strike and the expiry. From the result, the command extracts six values: premium, delta, gamma, vega, theta and implied vol. The premium is the option's price, and delta, gamma, vega and theta are the Greeks, which measure its sensitivities. If the user gave no strike or expiry, the command's defaults are ATM (at the money) and 3M. A Greeks table appears in the final report.